**Keeping auto-updates under an organization's ceiling**

An administrator who caps Claude Code's version may wonder whether an auto-update will install a release that then can't start. For native and npm installs, it won't: both background auto-updates and `claude update` leave out versions higher than the cap. The cap itself is the managed setting `requiredMaximumVersion`, which makes Claude Code exit at startup when the running version is newer and which needs Claude Code v2.1.163 or later.